**Q: My understanding is that governance review should run at the same time as access setup for a Claude pilot, not afterward. Correct?**

Correct, according to Anthropic's Claude adoption roadmap for financial firms. It says governance should be scoped in parallel with access setup during the foundation phase, the stage before the pilot launches. The reviews it names are model risk management, alignment with the US regulators SEC and FINRA, and a data-privacy review covering GDPR and CCPA. The same phase is when enterprise controls need to be configured: SSO (single sign-on), SCIM (a standard for provisioning user accounts), audit logs and custom data retention.